**The `defer` decision in the Claude Agent SDK**

`defer` is a decision that a `PreToolUse` hook can return when a user's response may be slow. With the `canUseTool` approval callback (`can_use_tool` in Python), a tool call needing approval or an answer waits until the callback returns. If the user could take longer than the process can reasonably stay running, register a hook that returns `defer` instead. After the turn ends with the `tool_deferred` stop reason, the process can exit and resume later from the persisted session.